**Q: Warehouse is hooked up to Claude Tag. What's the next thing worth connecting?**

Business context, according to Anthropic's data team. In its August 2026 article on running an analytics agent in Slack, the team said that connecting Claude Tag to a knowledge graph, internal search, or even just well-organized incident and changelog feeds is the highest-leverage information an organization can add after the data warehouse itself. Claude Tag can also be connected so that it reads and gets context from key channels across Slack. At Anthropic, this role is played by an internal knowledge index that catalogs documents, discussions and events across the company.